Claude Code might ignore the remainder of an organization's policy when one particular list is placed in an admin source that lacks `disableSideloadFlags`. The correct arrangement is an identical copy of the list in every admin source where `disableSideloadFlags` is set. The list holds exact MCP server names as strings, has no value by default, and belongs in managed settings only. It is `allowedMcpConfigFlagServers`, which permits an app's `--mcp-config` servers on Claude Code v2.1.359 or later.